A developer reading over Claude's packaging step for a customized plugin thinks it has a needless detour. Claude builds the archive in a temporary folder and then copies it, and she asks why it doesn't write the file straight to where the user picks it up.

The cowork-plugin-customizer skill in Anthropic's knowledge-work-plugins repository marks this as important: always create the `.plugin` zip in `/tmp/` first, then copy it to the outputs folder. Its reason is that writing directly to the outputs folder may fail due to permissions and leave behind temporary files. The skill's command shows both steps in order:

```bash
cd /path/to/plugin && zip -r /tmp/plugin-name.plugin . -x "setup/*" && cp /tmp/plugin-name.plugin /path/to/outputs/plugin-name.plugin
```

Here `zip` writes only to `/tmp/`, and `cp` places the finished file in the outputs folder.